**Q: I assumed one Claude Agent SDK process would multiplex all my users' sessions. If I run 10 at once, how many processes do I get?**

Ten `claude` CLI subprocesses. The count is one-to-one: N concurrent Agent SDK sessions means N subprocesses, and every one of them has its own process tree and its own transcript file.

One thing they don't get separately by default is a working directory. Unless you say otherwise, all ten inherit the working directory of your application, so they start in the same folder. When sessions need to be in different directories, set a distinct `cwd` in the options of each session's `query()` call.